Priya runs IT for an architecture firm and has been told to roll out Claude Desktop through the firm's own cloud provider. She opens a blank configuration and hopes there is one switch labeled "secure" that she can flip.

No such switch exists, but she has a starting point. For Claude Desktop on third-party (3P), a security profile is a set of configuration keys that an administrator can start from. There are three: Standard, Restricted and Locked down. They are examples, not built-in presets, so Priya cannot select one by name. She picks the profile closest to her needs, copies its keys and values into her configuration, and adjusts them for her environment. She then adds the inference-provider keys for her cloud to the profile she chose.